**Omitting `predefined_agents` from an agent update**

`predefined_agents` lists the saved agents that a lead agent may use in Claude Managed Agents (beta), once under `subagents` and once under `workflows`. Agents in either list are pinned to versions. An update to the lead that doesn't send the list keeps those pins exactly as they were, even if the referenced agents have newer versions. Sending the list is what resolves versions again: entries without `version` then pin to the latest. Both lists belong to `multiagent_20261001`, a type not offered on Amazon Bedrock.